**Two copy annoyances in Claude Code: `/copy` makes me pick from a list, and selecting text with my mouse copies it automatically. Fixable?**

Both have a setting. `copyFullResponse` makes `/copy` copy the full response without showing the picker. `copyOnSelect` is the key for turning off the automatic copying of text you select with the mouse, which applies in fullscreen rendering and in agent view.

Look for them in the right file. Claude Code keeps these two keys in its global config, `~/.claude.json`, rather than in a settings.json file. That rules out `~/.claude/settings.json`, despite the similar path, along with a project's `.claude/settings.json` and `.claude/settings.local.json`.